**One Session Manager abstraction**

The Session Manager abstraction is the single place where calls to the Zoom Video SDK Unity Wrapper should sit, according to the Video SDK Unity design guidance in the Zoom Plugin for Claude. The recommendation reads: "Keep wrapper calls behind one Session Manager abstraction." The plugin's architecture matches it, since the Unity scene and UI call the Session Manager Script and that script calls the wrapper.